**How do I just run a skill in Claude Code, right now, without Claude deciding?**

Begin your message with a slash and the skill's name. For a skill called `deploy`, send:

```text
/deploy staging
```

Because the name is at the very start of the message, Claude Code runs the skill directly. Position matters here. If the same name appears after plain text, as in `go ahead and /deploy to staging`, nothing runs directly; the name only gives Claude permission to run the skill for that message, and Claude judges from your wording whether you asked for it. For a direct run, keep the slash name first.